A developer building a novel-drafting app in TypeScript raises `max_tokens` to 32,000 so that Claude can write a long chapter in one call to `client.messages.create()`. The call now fails with an `AnthropicError`, and the request never leaves the developer's server.

The Anthropic TypeScript SDK causes this on purpose. Before it sends a non-streaming Messages request, the SDK uses `max_tokens` to estimate how long the request could take. Any value greater than 21,333 gives an estimate of more than 10 minutes. In that case the SDK throws an `AnthropicError` and doesn't send the request.

`AnthropicError` means that the SDK itself failed. It is the parent class of `APIError`, so an error handler that checks only for `APIError` doesn't match this failure. The recommended fix is to stream the response with `client.messages.stream()` and then call `finalMessage()` for the complete chapter.